`AWS_BEARER_TOKEN_BEDROCK` should be unset when an SDK client calls Claude Managed Agents on Amazon Bedrock (beta), so that the client signs requests with your AWS credentials. Those credentials should be an IAM role's. `AWS_REGION`, by contrast, is set, and its value has to be a region where Claude Managed Agents is available.

```bash
unset AWS_BEARER_TOKEN_BEDROCK
export AWS_REGION=your-region   # a region where Claude Managed Agents is available
```